A staff engineer must decide whether to page another team over an unsolved fault. The notes she has say "probably the proxy," and she can't tell how much weight that guess deserves or what was already excluded.

An investigation entry in the `lessons.md` log of Anthropic's On-Call Kit answers both questions with two fields:

```
- Rabbit holes eliminated: {{hypothesis → the evidence that killed it}}
- Confidence: {{~N%, and what the remaining % is, named}}
```

Each discarded theory is paired with the evidence that ended it. The confidence field gives an approximate percentage and also names what the remainder is. In the template's webhook example, "receiver was down" was eliminated by an uptime graph that stayed flat-green all week. Confidence was ~70% that the sender's identity is rewritten in transit, with the remaining 30% named as a silent drop between the proxy hops.